**Timeline: messaging between Claude Code sessions, 2.1.224 to 2.1.228**

Claude Code, Anthropic's agentic coding tool for the terminal, gained session-to-session messaging in version 2.1.224 and refined it over the following releases.

**2.1.224.** This release introduced cross-session `SendMessage`, a tool through which one Claude Code session can message another on any of the user's machines. A companion tool, `ListAgents`, discovers the sessions that can be reached. The feature was added for macOS and Linux. Two settings arrived with it, `crossSessionInbound` and `dialogExpiry`. Delivery depends on the recipient: when the receiving session runs with bypassed permissions, the message is held until the user approves it, and messages to other sessions are delivered automatically.

**2.1.225.** Before this version, a session could only reply to the user's Remote Control sessions on other machines after they had sent the first message. From 2.1.225, `SendMessage` can open the conversation itself by addressing such a session by name, and `ListAgents` lists these sessions in the form `name [ref]`. The release also protected addressing: a Remote Control recipient that the user has already confirmed is never swapped for a session of the same name on the local machine when its own list couldn't be checked.

**2.1.228.** The display changed. A cross-session message had appeared as a collapsed line, and it now shows its sender and body inline. Messages sent to Remote Control sessions on other machines also carry the user's Remote Control session name as the sender.